A Claude API request whose prefix has not been cached by a recent query is processed in full, and, when caching is enabled, the prefix is stored once the response begins. A later request that repeats that prefix up to the cache breakpoint, the marked end of the cached portion, uses the stored version and runs faster at lower cost. This check, reuse and write sequence is how prompt caching works.